**Postmortem: two causes behind a cold prompt cache (Claude API, TypeScript SDK)**

*Summary.* A scheduled job queried `claude-opus-5-6` about a long equipment manual every 20 minutes. The manual sat in a system block marked for prompt caching, yet `response.usage.cache_read_input_tokens`, the count of tokens served from cache, stayed at zero.

*Cause one: the entry expired.* The block carried `cache_control: { type: "ephemeral" }` with no time-to-live (TTL). A cache entry lasts 5 minutes by default, so it was gone before the next run. Adding `ttl: "1h"` stretches the lifetime to 1 hour, which covers a 20-minute gap.

*Cause two: the prefix kept changing.* The job built the system text with `Date.now()` ahead of the manual. Prompt caching matches the request prefix byte for byte, and any altered byte invalidates all that follows it. A longer TTL alone would not have helped.

*Fix.* The timestamp left the system prompt, which is now frozen, and the block gained the longer lifetime:

```typescript
system: [
  {
    type: "text",
    text: "You are an expert on this large document...",
    cache_control: { type: "ephemeral", ttl: "1h" },
  },
],
```

In this shape `cache_control` stands alongside `type: "text"` and `text` in a block of the `system` array, and `ttl` lives inside the `cache_control` object with `type: "ephemeral"`.

*Follow-up actions.*

- Keep the system prompt byte-identical between runs.
- If tools are added, send them in a deterministic order.
- Decide deliberately where volatile values go, since they invalidate whatever comes after them.